**Q: Claude Science's database skills are basically document retrieval, one source at a time, in a black box. Right?**

That description is wrong on each point. The database skills in Anthropic's Claude Science are pre-built Python skills that run code instead of retrieving documents. Because they run code, Claude can chain them inside a single analysis. For example, it can pull a gene's variants from one database, cross-reference drug interactions in another, and check expression across cell types in a third.

They are also open to inspection, since each skill is open source. Computational teams can read the query logic, pin versions, or extend a skill with their organization's own filters and output formats.